**Claude in Chrome in HIPAA-enabled organizations**

Claude in Chrome is available to use in Claude Enterprise, but sending data to third parties via it isn't covered under Anthropic's Business Associate Agreement (BAA). Organizations that have enabled HIPAA have it off by default. An Owner can turn it on in **Organization settings > Claude in Chrome**. Administrators who enable it are responsible for ensuring their workforce uses it in compliance with applicable legal obligations.